# Breakout Rooms as a Host-Controlled Feature in the Zoom Meeting SDK for Web

Anthropic's knowledge-work-plugins repository on GitHub contains a partner-built Zoom plugin, a Claude plugin for planning, building and debugging Zoom integrations. Among its Meeting SDK web references is a short document titled "Web Component View: Breakout Rooms (What's Possible)". It is written for questions like "How do I create breakout rooms in Component View?"

That question names one of two view types in the Zoom Meeting SDK for web. Client View works through `ZoomMtg`, and Component View works through `ZoomMtgEmbedded`.

The reference begins by confirming context rather than by giving instructions. Two things are settled first: whether the person asking is the host or a participant, and whether the integration uses Client View (`ZoomMtg`) or Component View (`ZoomMtgEmbedded`).

Both questions connect to a part of the document headed "Reality Check", which states that breakout rooms are a host-controlled feature. An SDK user interface that supports breakout rooms does not settle whether code can manage them. According to the reference, creating, opening or closing breakout rooms programmatically often requires three conditions:

- the correct role, meaning host or co-host
- breakout rooms enabled for the meeting
- supported APIs for the view type in use

The first condition matches the opening question about role, and the third matches the opening question about view. The second concerns the meeting itself, apart from the person or the view. The reference says these conditions are "often" required, and it applies that statement even to cases where the SDK UI already supports breakout rooms.